Jun asked Claude in a Cowork thread to switch to Claude Haiku 4.5 for a renaming job, and Claude didn't switch. Jun's company deploys Claude Desktop with its own model provider and has turned on the project coordinator, which lets users ask Claude to change a thread's model or, in the project's chat, the model that new threads start with.

In both places, Claude doesn't pick a model that Claude Desktop knows can't run Auto mode, and Claude Haiku 4.5 is such a model. While that chat or thread is in Auto mode, Claude also doesn't pick a model that Claude Desktop can't recognize.

The limit applies to Claude's choice only. Jun can pick any model by hand in the thread, or in the project's settings.